Of everything a plant configures in Claude for Manufacturing, the plugin's config profile contract singles out timekeeping as the highest risk. The profile, a Markdown plant setup file read by every skill, lists each data source on its own row, following `time-config.md`. A row names the system or export, gives its timezone, says whether it is zone-aware, notes any observed skew, and shows when it was checked. The column headings are Source, Timezone, Zone-aware, Observed skew and Checked, and the table is headed `### Source clocks`.